**Where to turn for sample moderation work or for guarding Claude interactions**

Developers who want guidance on moderating how people interact with Claude should read "Mitigate jailbreaks and prompt injections", which treats that subject apart from the moderation of user-generated content. Those who would rather see an example of Claude doing content moderation can open the recipe in the Claude Cookbook, found at https://platform.claude.com/cookbook/misc-building-moderation-filter.